**Does describing a calculator to Claude make it calculate?**

No number comes out of a tool's name, description and schema. When Claude decides that a premium is needed, the application gets a signal to run the tool, together with the argument values Claude chose, such as make, model, year, mileage and driver age. Executing the calculation is left to code the developer wrote. Anthropic's Python insurance chatbot on the Claude API passes those arguments to its own function:

```python
premium = get_quote(**func_params)
```

Here `func_params` holds Claude's arguments. The arrangement is called client-side tool use, and the signaling part is the tool definition, `get_quote` in this example.